**Choosing an nf-core pipeline by analysis goal**

For germline and somatic variant calling on WGS/WES data, the nf-core pipeline to use is sarek. Chromatin accessibility analysis calls for atacseq, and gene expression or differential expression calls for rnaseq. Any of the three can run on local sequencing data or on public data from GEO/SRA through the Nextflow Pipelines skill, which ships in Anthropic's Bio-Research plugin for life science researchers.